**`write_to_file` after a Files API download**

`write_to_file` is the method that saves downloaded file content to a local path in the Claude Python SDK. For a file produced by an Agent Skill, it is called on the object that `client.files.download` returns. The download runs only if a file ID was extracted from the Messages API response:

```python
if file_id:
    output_path = Path(tempfile.gettempdir()) / "renewable_energy.pptx"
    file_content = client.files.download(file_id=file_id)
    file_content.write_to_file(output_path)
```

This example, which uses Python's `Path` and `tempfile`, places the presentation in the system temp directory.